On her first day with a brewery's order-taking agent, a contractor is asked to change a server setting in two places: a staging machine that uses Docker Compose and a production Kubernetes cluster. She finds a YAML file on staging and searches the cluster for a file with the same name, without success.

A self-hosted Claude Managed Agents server always reads its settings from one YAML file, but where that file lives depends on the deployment:

- **Docker Compose:** the file is `compose.config.yaml`, which sits beside `docker-compose.yml` in the extracted archive.
- **Kubernetes:** the file is the `server.config` value of the server Helm chart, and it is edited in the values file.

She edits `compose.config.yaml` for staging and `server.config` in the values file for production. Credentials stay out of both, and the servers need a restart after either edit.